# Questions and answers: `claude mcp add --web` stopped on an Enterprise plan

**I ran `claude mcp add --web` with our internal MCP server's address, and it stopped. Why?**
On Team and Enterprise plans (Claude Code v2.1.332 or later, claude.ai login), the command stops when the address is neither a connector your organization added nor a verified directory listing. It also stops when it reports `Claude Code couldn't check this address`. A connector is a remote MCP server attached to claude.ai.

**What should I look at first?**
Open claude.ai/customize/connectors and search for the connector. If you find it, connect it there.

**And if it's missing?**
It has to be added in **Organization settings > Connectors** on claude.ai. Ask an Owner, or do it yourself if you're able to, and then run `claude mcp add --web` again.

**Once it's connected, how does Claude Code pick up the tools?**
Either start a fresh session or run `/reload-plugins` in your current one, since that command covers connectors too. Running `/mcp` afterward lets you check that the connector is listed.

**Did `--web` write anything to my Claude Code configuration?**
No. A connector added this way is stored on the claude.ai account, and the Claude Code configuration stays as it was.

**Our server needs a custom header. Is `--web` the right route at all?**
It isn't. Headers, scope, and OAuth options are set with `claude mcp add --transport http`, which adds the server to your Claude Code configuration instead of to claude.ai. Use that form whenever you need one of those settings or want the entry kept in Claude Code.